In the week after November 20, 2026, an operations coordinator at an events agency was puzzled. His Primary Owner had switched on the feature that lets Claude work in desktop apps, yet a task he started with the "Cowork" option couldn't use it.

Where he started the task was the explanation. Anthropic's changelog entry of that date, announcing the computer use beta for Claude Team and Enterprise plans, said that computer use worked in the new Claude experience, where "Chat and Cowork unified" is turned on. It did not work in tasks started with the separate "Cowork" option, and at that point it did not work in Claude Code either.

His route was to use the new Claude experience in Claude Desktop. The Claude Code limit changed later: a December 10 update added support there.